**Per-message effort on Claude Opus 4.8 and Claude Sonnet 5 retries**

Per-message effort, which sets effort through a message in the conversation, is a feature that Claude Opus 4.8 and Claude Sonnet 5 lack. Your own retry after a refusal handles the message as follows:

| Retry | Effort message |
| --- | --- |
| No credit token, either model | Leave it out |
| Credit token, Claude Opus 4.8 | Leave it in |
| Credit token, Claude Sonnet 5 | Leave out the message and the token |

If the retry returns a 400 error for the message, omit both the message and the token.